Mei is a graduate student who uses Claude Code daily for her thesis scripts and wants all of it covered by what her Claude subscription includes. Once a month, her lab asks her to run a job on the lab's own key. She wonders whether to save that key in her shell setup for convenience.

She should not. To run Claude Code on a Claude subscription's included usage, the `ANTHROPIC_API_KEY` environment variable has to stay unset, because Claude Code prefers a key found there over the subscription and charges the key's account at API pay-as-you-go rates. An empty environment prevents those unexpected API charges. For the occasional lab job, she sets the key temporarily, just when she needs it. On macOS or Linux, that covers only the current terminal session:

```bash
export ANTHROPIC_API_KEY='your-api-key-here'
```

Afterward, `unset ANTHROPIC_API_KEY` clears it from that terminal.